**Pull request comments: the scope notes in a Linked billing setup doc**

A developer submitted these internal notes for an OAuth app that uses Linked billing, the Claude Platform beta in which customers pay for Claude usage through their own organization. The team wants every billed request to use the customer's own access token.

```text
Federation rule scope:    workspace:developer, org:admin
Federation rule audience: (blank)
Offline access:           on
Approval asks for:        org:billing_attribution
```

**Line 1.** Drop `org:admin`. It covers the entire Admin API. The federation rule lets our back end call the Claude API as the operator service account, and the default `workspace:developer` is what it needs to create user profiles, check whether customers are linked and unlink them.

**Line 2.** A blank audience usually won't equal the app's **Expected audience**. When the two differ, the back end needs two JWTs, so plan for that.

**Line 3.** Approved. Wanting the customer's token on each billed request is one of two reasons to turn on **Offline access**. The other is code we don't fully control, such as an agent in a sandbox, calling Claude for a customer. Access tokens expire within 1 hour, and a refresh token obtains new ones without asking the customer again.

**Line 4.** Two problems here. `org:billing_attribution` is deprecated, and the current scope is `billing:attribution`. If the old scope still appears on the **Permissions** tab, be aware that removing it can't be undone. Also, the **Offline access** switch merely allows us to ask for `offline_access`. No refresh token comes unless the approval request names it:

```text
Approval asks for: billing:attribution offline_access
```